Neither way of compacting works in one particular Claude Messages API state: `messages` contain a running or late result from an async tool, together with a block that an earlier compaction on demand returned. Switching to compaction at a token threshold doesn't help there, since the API rejects it on such a request. The way out is to end each running call, give every async call a single final result in place of its first one, and remove the late results. Once the calls are ordinary, the request can set the `compaction` parameter again.